# How to Write an Input for the `javascript_exec` Browser Action

`javascript_exec` is an action of the browser toolset in the Claude Messages API. It executes JavaScript in the page context and returns the value of the last expression.

**1. Put the code in `text`.** The input object, `BrowserJavaScriptExecInput`, has two fields. The first is `text`, a string that holds the JavaScript to execute in the page context.

**2. Use what the page provides.** The code runs with access to the DOM, `window` and page variables.

**3. End on an expression and leave out `return`.** The API reference is explicit: "Write the expression you want evaluated — do NOT use `return`." To get the sum of two numbers, the input is written like this:

```json
{"text": "2 + 3"}
```

Writing `return 2 + 3` in `text` would break that rule.

**4. Name a tab only when needed.** The second field, `tab_id`, is optional and says which tab to act on.

**5. Recognize the block that carries the input.** A call to this action is represented by a `BrowserJavaScriptExecToolUseBlock`. Its `type` is `"tool_use"`, its `name` is `"javascript_exec"` and its `toolset_name` is `"browser"`. It also has an `id` string that matches the pattern `^[a-zA-Z0-9_-]+$`, a `caller`, and the `input` object built in the steps above. The blocks for three sibling actions, `BrowserHoldKeyToolUseBlock`, `BrowserHoverToolUseBlock` and `BrowserKeyToolUseBlock`, have the same shape, with `name` set to `"hold_key"`, `"hover"` and `"key"`.

**6. Keep the config object separate from the input.** The Messages API defines config override objects for individual browser actions. The one for this action is `BrowserJavaScriptExecConfig`. Its counterparts include `BrowserHoverConfig` for `hover` and `BrowserKeyConfig` for `key`.